**How does the Analytics API show whether developers are accepting or rejecting what Claude Code proposes?**

Two objects in the Claude API's organization Analytics endpoints cover this. `AnalyticsToolActionCounts` holds the counts for a single Claude Code tool type and has two number fields: `accepted_count` is the number of tool proposals accepted, and `rejected_count` is the number of tool proposals rejected.

`AnalyticsToolActions` works at the next level up. It gives those accepted and rejected counts per tool for Claude Code's file modification tools. The names are similar, so remember that the one ending in `Counts` describes one tool type and the other covers the file modification tools, tool by tool.